**Q: Why doesn't the ELA differentiation skill swap in an easier text for below-level readers?**

Rule R3 (text access) in the English language arts (ELA) reference of Anthropic's `k12-lesson-differentiation` skill has all three tiers, Below, At and Above, work with the same grade-level text. Text complexity stays fixed, and access to the text is what gets adjusted. The reference calls this the foundational ELA differentiation principle. Its reasoning is that handing below-level students an easier text closes off grade-level engagement rather than building toward it. Claude is therefore told to scaffold how students get into the grade-level text instead of replacing it.